December 16, 2026 and January 8, 2027 are the dates on which users lost access to the standalone Claude Science desktop app. The later date, January 8, 2027, applied to Enterprise, and the earlier one was the general cutoff. What ended on those days was the separate app, since Claude Science had moved into Claude, where it adds scientific research tools to chats.